**Full-replacement compaction on the client**

Client-side compaction means application code, not the Claude API, condenses the conversation. One approach for Claude Fable 5.1 is full replacement: discard the entire history and send one summary message plus the new user turn, with nothing else. No thinking blocks carry over, so none can fail the prefix check, which rejects a block once anything before it has changed. The model then thinks afresh on the compacted conversation.